**True or false: four beliefs about the API credits in Claude Max, Ultra, and Team plans**

Each of these plans includes monthly credits for the Claude API, delivered to a linked Claude Console organization. Test these statements against how the credits actually work.

**"They pay for anything with Claude in the name."** False. The credits work only on the Claude Platform, where they cover the Claude API, Claude Managed Agents, the Claude Agent SDK, and the Console playground. Claude Code isn't covered, and neither is extra usage in the Claude apps. No cloud platform is covered either, and using the Claude Console with a cloud platform doesn't change that.

**"A plan bought on an iPhone doesn't count."** False. Eligible plans purchased through Claude for iOS or Claude for Android qualify. The claim, however, is made on claude.ai in a web browser.

**"Auto-reload waits until the included credits are gone."** False. Auto-reload, the setting that tops up credits at a threshold you choose, watches only the purchased balance. When that balance reaches the threshold it reloads, whether or not included credits remain. The spending order is a separate rule: included credits are used first, and purchased credits after them.

**"An ineligible subscriber sees no API credits option at all."** True. Subscribers who aren't eligible don't see API credits on their settings page. Someone who believes the plan should qualify and still finds nothing there should contact support.